**Syntax check: making a Claude upload temporary in Java.** *What do I add to the builder so a file lasts 24 hours?*

Add `expiresInSeconds` to `FileUploadParams` and give it a long value. Twenty-four hours is `86400L`:

```java
import com.anthropic.models.files.FileMetadata;
import com.anthropic.models.files.FileUploadParams;
import java.nio.file.Paths;

FileMetadata temporary = client.files().upload(
    FileUploadParams.builder()
        .file(Paths.get("/path/to/doc.pdf"))
        .expiresInSeconds(86400L)
        .build());
```

This uses the Claude Files API through `client.files()`, which needs Claude Java SDK 2.56.0 or later and no beta header. The seconds count from the upload, must fall between 3,600 and 7,776,000, and can't be changed later. Treat the file as temporary, but not as guaranteed deleted: expiry isn't a guaranteed-deletion control, so read File expiration in Anthropic's Files documentation before depending on it for data handling.